A data-analysis agent that chains many tool calls has a helper function which stamps the same thinking configuration onto the main request and every backup model. With the type `between_tools`, the Claude API returns a 400 `invalid_request_error`:

```text
fallbacks.{index}.thinking: `thinking.type` "between_tools" cannot be set on a fallback entry; set it on the top-level `thinking` instead
```

The backups are entries in `fallbacks`, the field for server-side fallback, a beta (header `server-side-fallback-2026-07-01`) that retries a refused request on another model. An entry may have its own `thinking` field, but that field can't use the type `between_tools`.

The developer has two fixes. One is to set `between_tools` only on the request's top-level `thinking`. The other is to give the entry a different thinking type.